**Claude Desktop installed fine on my Ubuntu laptop, so Cowork should just work too, right? I'm a bit short on disk space.**

Not necessarily. Claude Cowork and Unified Claude on Linux (beta) have setup requirements of their own, on top of what the Claude Desktop app needs. Before either can start, your machine must have about 25 GB of free disk space for the workspace image and at least 8 GB of RAM. While the workspace is running, it uses 4 GB. If your laptop has much less than 25 GB free, clear space first. Cowork, which lets you hand complex multi-step tasks to Claude without a terminal, also requires a paid plan: Pro, Max, Ultra, Team or Enterprise.